Mounting a file in a Claude Managed Agents session (beta) requires a `file_id`, and that value comes from uploading the file first. In Python, pass a `Path` pointing at the local file to the Files API upload method, `client.files.upload`, and read `id` from the result:

```python
file = client.files.upload(file=Path("data.csv"))
resource_entry = {"type": "file", "file_id": file.id}
```

The dictionary above is an entry for the session's `resources` array. On Amazon Bedrock, sessions obtain files without this Files API step.